A developer can keep a newer version of Claude's web fetch tool while switching off dynamic filtering, the code-based trimming of fetched content. One reason to do so is zero data retention (ZDR): versions from `web_fetch_20260209` onward are ineligible for Legacy ZDR and EFS ZDR by default precisely because they use that filtering. The switch is `"allowed_callers": ["direct"]` on the tool, shown here in a Python `tools` list for the Messages API:

```python
tools = [
    {
        "type": "web_fetch_20260318",
        "name": "web_fetch",
        "allowed_callers": ["direct"],
    },
]
```